**I read that LinkedIn Posts Skills - Automations.app is instruction-only and has no telemetry. So nothing I type ever leaves my machine, right?**

That conclusion goes further than the plugin's Claude marketplace listing does. The listing does describe LinkedIn Posts Skills - Automations.app as "Instruction-only, no built-in network client or telemetry," so by its account the plugin ships no networking component or usage reporting of its own. It then adds two warnings. First, your AI host, the application that runs the skills, may process inputs remotely. Second, optional authorized tools may send queries or report parameters to providers. The absence of a built-in network client is a claim about the plugin itself, and data can still travel through the host or through tools that have been authorized.